Lucía is building a Model Context Protocol (MCP) server for her recipe-planning service. She wants each home cook to say yes before an AI application can read that cook's saved meal plans, and she wonders whether she has to design this permission step from scratch.

She does not. The core MCP specification already contains an authorization framework, and it is built on OAuth 2.0. The framework covers the common case well: a user is present and interactively gives an MCP client, the application connecting to the server, permission to access that server on the user's behalf. Lucía's cooks fit this pattern exactly, so she follows the authorization framework in the core specification. MCP's separate authorization extensions target other situations, such as machine-to-machine integrations and enterprises with centralized identity providers.